**Getting a Ruby project ready to call Claude Managed Agents**

A developer who wants to create Managed Agents environments, agents and sessions from Ruby needs two steps before writing any API call: install Anthropic's Ruby SDK, then load it in the script. One word covers both steps, since the gem and the required library are each called `anthropic`.

```bash
gem install anthropic
```

```ruby
require "anthropic"

client = Anthropic::Client.new
```

The shell command puts the gem on the machine, and `require "anthropic"` brings it into the program.